**Reviewing a pull request that adds a `top_p` override to our Claude calls made with the OpenAI SDK. We count on the text watermark. Approve or block?**

Block it. In the Claude API's OpenAI SDK compatibility layer, text generated for a request that sets `temperature` or `top_p` to a value other than the Claude API's default might not carry the text watermark. Whether that happens depends on the model. An application that relies on the watermark should omit both parameters, so confirm that no `temperature` is being sent either.

There's a second reason to reject the change on some targets. On Claude 4.7 and later models and on Claude Mythos Preview, a `top_p` other than `0.99` returns a 400 error through this layer, as does a `temperature` below 1.